**Is there any way to get Claude to report its own progress while it works through a long Agent Skill task, without me building logging around it?**

Yes. For a particularly complex workflow, put a progress checklist in `SKILL.md`, the Skill's main instructions file, and tell Claude to copy it. Claude pastes the list into its response and checks off items as it completes them. The checklist is a plain code block with a header line and one `- [ ]` line per step:

````markdown
Copy this checklist and check off items as you complete them:

```
Task Progress:
- [ ] Step 1: Analyze the form (run analyze_form.py)
- [ ] Step 2: Create field mapping (edit fields.json)
- [ ] Step 3: Validate mapping (run validate_fields.py)
```
````

The list serves two readers. Claude uses it to keep its place in the multistep task, and you use it to see what is finished and what remains.